**A conversation at the whiteboard: losing the last few messages**

A junior developer had a coding-assistant chat on the Claude API that was growing too long. She had tried on-demand compaction, a beta feature in which the API condenses messages into a summary block, and was unhappy with one result.

"The summary paraphrases the user's most recent instructions," she said. "I need those exactly as typed."

Her colleague suggested keep-tail compaction, also in beta on select models. "Have the older turns summarized, and send the final few turns after the summary, word for word."

"Which parameter protects them?"

"None does. Whatever messages you put in a compaction request get summarized, all of them. You choose a cut point in your own history. Messages ahead of the cut go into the compaction request, and everything from the cut onward stays out of it."

"So I could hold back twenty turns to be safe."

"You could, but Claude receives each kept turn again at its full length. The bigger the tail, the less space the compaction gives you back."

She drew a line through the middle of an exchange in which Claude had called a tool. He moved it. "A tool call and its result belong on the same side. If the messages you send for compaction finish on an `assistant` turn whose tool call is still unanswered, the API rejects the request."

"And once I have the block?"

"The next request opens with the returned block. The kept turns come second, and the new `user` message is last. Don't tidy the kept turns. Send them as your history has them, with their thinking blocks."